**What is Actively in the Claude marketplace?**

Actively is a plugin listed in the Claude marketplace under the tagline "1:1 account agents for GTM teams", where GTM stands for go-to-market. Adding it to Claude gives you direct access, from inside Claude, to the per-account agents run by Actively AI. These agents are described as always-on, and each one is tied to a single account, which is what "1:1" refers to. According to the Actively listing, the agents help you drive the next best action on an account and win more deals. Those benefits are the listing's own claims about the product.